**`repository_forbidden_error` and `repository_not_found_error`**

These two error types belong to `session.error` events in the Claude API's beta Managed Agents sessions, and each reflects a different answer from the repository host. `repository_forbidden_error` means that the host refused access to the repository. `repository_not_found_error` means that the host reported the repository as not found. Both error objects include `message`, `retry_status` and `repository_url`, which is a string or null.